`--opt-in` is the switch on `aws bedrock put-trusted-access-program-project-enrollment` that controls Enterprise Frontier Safeguards (EFS) for a single end customer's project on Amazon Bedrock. The value `enabled` enrolls the project:

```bash
aws bedrock put-trusted-access-program-project-enrollment \
  --program-identifier anthropic-efs \
  --project-identifier "$PROJECT_ID" \
  --opt-in enabled \
  --region us-east-1
```

Repeating the command with `disabled` in place of `enabled` turns EFS off for that project. From then on, Claude requests that continue to name the project can fail with a 400 error.